**Q: If a part is clearly beyond what our plant can make, I gather Claude for Manufacturing's quoting chain stops before bothering the customer, but I can still override it. Have I got that right?**

Yes. Step 3 of the `rfq-to-quote` skill checks the RFQ against the plant's constraints, and a hard disqualifier stops the sequence there with a no-bid recommendation and its specific reason, before the customer is asked anything.

Two limits apply. The stop covers the sequence and not the inquiry, so the estimator can override and proceed, and the inquiry stays open. Also, only violations determinable from stated facts qualify. Anything that rests on a missing field becomes a scoring input for step 5, the provisional bid/no-bid.